While adding an AI tutor to a language-learning app, a developer keeps copying reference pages into her coding session so that Claude has current details on calling Anthropic's API. The copying is slow and has to be repeated each session.

The Claude API skill does this job. It is an open-source Agent Skill, meaning a package of guidance that Claude loads when relevant, published by Anthropic. It supplies up-to-date API reference material, SDK documentation and best practices for eight programming languages.

There are two ways to get it. It comes bundled with Claude Code, so a developer already working there has it. It can also be installed from Anthropic's skills repository at https://github.com/anthropics/skills. If she writes the tutor integration in Claude Code, she can stop pasting reference pages and rely on the bundled Skill.